**Command design best practices in the command-development skill**

The command-development skill in Anthropic's plugin-dev plugin lists five best practices for designing Claude Code slash commands:

1. **Single responsibility:** one command handles one task.
2. **Clear descriptions:** the description is self-explanatory in `/help`.
3. **Explicit dependencies:** the `allowed-tools` frontmatter field, which specifies the tools a command can use, is set when needed.
4. **Document arguments:** `argument-hint`, the field describing expected arguments, is always provided.
5. **Consistent naming:** names follow a verb-noun pattern, such as review-pr or fix-issue.